For a real estate investor's due diligence agent, the developer wrote a crude limiter by hand: count the loop iterations, and cut the run off at a fixed number. The agent pulls zoning records and permit histories over many steps, and it is being moved from Claude Opus 4.8 to Claude Opus 5.6.

Task budgets, a beta feature of Claude Platform, are worth trying here. The Claude Opus 5.6 migration checklist suggests them for agentic work, meaning multi-step jobs like this one, when the starting model is Claude Opus 4.8, Opus 4.7, Opus 4.6, Opus 4.5 or Opus 4.1.

The item is something to try, and the feature is in beta. The developer can migrate the Messages API code, run the agent with task budgets in a development environment, compare the results with the hand-made limiter, and only then switch production traffic.